`max_tokens` has two recommended starting values on Claude Opus 5.6: 128,000 for agentic coding, or 64,000 for other work at `xhigh` or `max` effort. Java and PHP call the parameter `maxTokens`, while C# and Go call it `MaxTokens`. Thinking counts toward the limit, which means that a low value can cut off a long turn. When a Messages API request uses limits this large, stream the response.